Cache writes and cache reads are billed at separate rates when prompt caching is used with Claude Opus 4.7. All figures are per million tokens (MTok):

- 5-minute cache write: $6.25 / MTok
- 1-hour cache write: $10 / MTok
- Cache read: $0.50 / MTok

Both write prices sit above the model's $5 / MTok base input price, while the read price is well below it. The read price differs by model, so the $0.50 figure should not be assumed for other Claude models.